**Q: I assumed that re-running setup on an existing Claude Tag channel would either throw a conflict or wipe its settings. Which is it?**

Neither. When Set Up Slack Channel targets a channel that's already set up (Claude Tag already holds a settings record for it), the Claude Tag API returns that channel and applies whichever settings your request includes. Settings that you leave out keep their current values.

Two consequences are worth handling. First, the request does write: a setting that you send is applied to the existing channel. Second, the status is `200` for an existing channel and `200` for a new setup, so the status code can't tell you which case occurred. The Claude Tag API is in beta and available to Claude Enterprise organizations only.